**A `null` field although no unset members were requested**

Priya wrote instructions in claude.ai but never filled in Cowork's **Global instructions**. Her record still comes back, with `"conversation_preferences": "Keep answers brief and cite sources."` beside `"cowork_global_instructions": null`, so client code has to accept `null` in either field. This follows from the default behavior of the Claude Compliance API's user preferences endpoint (beta, Claude Enterprise only), which lists members with at least one value set and not withheld. The bare request below fetches the first page:

```bash
curl --fail-with-body -sS \
  "https://api.anthropic.com/v1/compliance/organizations/91012d09-e48b-438e-a489-1bebfd8fa6f9/user_preferences" \
  -H "x-api-key: $ANTHROPIC_COMPLIANCE_ACCESS_KEY" \
  -H "anthropic-version: 2026-10-21"
```